**Letting an assistant see the subscription numbers**

Priya runs a small scheduling-software company, and every Monday she wants to know how many subscribers she has, what recurring revenue looks like, and who has left. Claude can't help with any of that unless it can reach her data. In the Claude marketplace she finds ChartMogul, listed as a plugin under the line "Analyze subscribers, recurring revenue, and churn."

The plugin works through ChartMogul's MCP server. According to the listing, that server gives AI assistants secure access to a company's subscription analytics and customer data, which is the connection Priya was missing. To set it up, she opens the ChartMogul page at claude.com/marketplace/plugins/chartmogul and selects "Add to Claude," which opens in a new tab.